**Reviewer Briefing: Citations in an earnings-analysis Report**

This briefing covers the sourcing rules of the earnings-analysis skill, part of the earnings-reviewer plugin in Anthropic's anthropics/financial-services repository. The skill specifies earnings updates of 8-12 pages and 3,000-5,000 words, in Times New Roman unless the user chooses otherwise. Each holds 8-12 charts and 1-3 summary tables, and citation is mandatory for every one of them.

**Form.** A citation names specific sources and links to them. In Word, the document name appears as blue, underlined text that opens with Ctrl+Click, and plain text URLs are not acceptable. The skill gives this pattern:

```
Source: Q3 2024 10-Q filed November 8, 2024; Company earnings release
        [Hyperlink "10-Q" to: https://www.sec.gov/cgi-bin/viewer?accession=...]
        [Hyperlink "earnings release" to: https://investor.company.com/news/q3-2024]
```

**Required materials.** Six items are listed for every update. They are the earnings release with date and URL, the 10-Q quarterly filing with filing date and EDGAR link, the dated earnings call transcript, the investor presentation or supplemental materials if available, the dated consensus estimates source (Bloomberg, FactSet or similar), and prior guidance from the previous quarter's materials.

**Closing list.** A "Sources" section ends the report and lists all materials with their URLs.

**Further checks.** The skill's verification checklist adds several tests. Beat/miss analysis, which compares results with estimates, must cite the consensus source with a date. A change in guidance must cite both the current and the prior guidance. Key statistics need footnotes. All URLs must be clickable hyperlinks, and all SEC filings must link to the EDGAR viewer.